Getting a big document from a client to an agent depends on every proxy along the way, not only on the self-hosted Claude Managed Agents server at the end. An operator who routes traffic through a proxy has to make room for uploads that are both large and slow: up to the 500 MB body size and 50-minute duration that the proxy should allow, with buffering turned off and the idle timeout above 10 minutes. The route to configure is `POST /v1/files`, the upload call of the preview Files API.